**Laptop's managed settings turn the sandbox on. Enterprise Admin Console doesn't. Which does Claude Code obey?**

The stricter value. While a developer is signed in to your console-managed organization, Claude Code handles switches that only restrict by taking whichever of the two values is stricter. `sandbox.enabled` is one of those switches, so in your case the computer's setting keeps the sandbox on.

Other examples of the same kind are `permissions.disableBypassPermissionsMode` and `allowManagedHooksOnly`. The rule works in both directions: the stricter value applies whether it comes from the computer's managed settings or from your console settings.